**`data_residency` when it is omitted from Create Workspace**

`data_residency` is the optional object that holds a Workspace's data residency configuration in the Claude API's Create Workspace request (`POST /v1/organizations/workspaces`). When a request leaves it out, three defaults apply: `workspace_geo`, the region for data storage, is `"us"`; `allowed_inference_geos`, the permitted inference geos, is `"unrestricted"`; and `default_inference_geo`, used when inference requests omit the geo parameter, is `"global"`. Omitting the object gives the same configuration as sending this:

```json
{
  "name": "Workspace Name",
  "data_residency": {
    "workspace_geo": "us",
    "allowed_inference_geos": "unrestricted",
    "default_inference_geo": "global"
  }
}
```